**I leave Claude Code running overnight with `--dangerously-skip-permissions`. If it hits the prompt for a risky `rm`, won't it sit there until morning?**

No, not by default on current versions. Claude Code 2.1.281 (September 23, 2026) changed the dangerous `rm` prompt in `--dangerously-skip-permissions` and in auto mode to wait 2 minutes for an answer. If nobody responds, the command is denied with a rewrite hint, so an unattended session keeps going. The timeout ends in a denial, not an approval, so that `rm` command does not run.

To turn the timeout off, set this variable:

```bash
CLAUDE_CODE_DISABLE_DANGEROUS_RM_TIMEOUT=1 claude --dangerously-skip-permissions
```